**Q: I've given Claude a meta-tool that wraps other tool calls. Do I need two code paths, one for when it uses the wrapper and one for when it calls the tools directly?**

One loop is enough if a helper does the branching. The Claude Cookbook notebook "Encouraging parallel tool calls with a batch tool" (March 5, 2025, Python, `claude-sonnet-5-5`) computes each `tool_result` block's content with `process_tool_with_maybe_batch(tool_call.name, tool_call.input)`:

```python
import json

def process_tool_with_maybe_batch(tool_name, tool_input):
    if tool_name == "batch_tool":
        results = []
        for invocation in tool_input["invocations"]:
            results.append(
                process_tool_call(invocation["name"], json.loads(invocation["arguments"]))
            )
        return "\n".join(results)
    else:
        return process_tool_call(tool_name, tool_input)
```

`process_tool_call` runs `get_weather` or `get_time` by name. Direct parallel calls to those two tools pass straight through, while a single `batch_tool` call has its invocations unpacked. The batch tool is optional: you don't need it if the model already returns every call in one turn.